An indie game team starts a fresh agent run against the same engine repository many times a day: one to review a change, another to investigate a crash report. Worried about waiting for the code to download each time, a developer begins sketching a home-made scheme for keeping a copy of the repository around.

Claude Managed Agents (beta) already caches GitHub repositories that are mounted into session sandboxes. Future sessions that use the same repository start faster as a result. The team keeps listing the repository as a `github_repository` resource in each new session, shown here with the Python SDK:

```python
session = client.beta.sessions.create(
    agent=agent.id,
    environment_id=environment.id,
    resources=[
        {
            "type": "github_repository",
            "url": "https://github.com/org/repo",
            "authorization_token": "ghp_your_github_token",
        },
    ],
)
```

The benefit goes to later sessions on a repository that an earlier session has used, which matches this team's pattern of many runs on one codebase.